**Q: First time writing a Drive search. How do I combine several conditions, and what do I do when a file name has an apostrophe in it?**

Searches in the Google Drive API v3 go in the `q` param of `files.list`, the method behind `GET /files`. The google-drive-api skill in Anthropic's claude-tag-plugins repository sets out the grammar: join terms with `and` or `or`, negate with `not`, and group with parentheses. String literals take single quotes, and a `'` or `\` inside a literal is escaped with `\`.

```
(name contains 'report' or mimeType = 'application/pdf') and trashed = false
not name contains 'report'
name = 'team\'s report'
```

The last line handles the apostrophe case.